Eight to twelve pages is the required length for a quarterly earnings update, and the first page is laid out as an earnings summary. Its title has to include "EARNINGS UPDATE" rather than "Initiating Coverage" and should reflect the event itself, in the manner of "Strong Q3 Results...". These structural rules appear in the format checklist of the earnings-analysis skill, which belongs to the earnings-reviewer agent plugin in Anthropic's GitHub repository anthropics/financial-services.